**When Delete External Storage deletes at once**

The Claude API's beta Delete External Storage endpoint (`DELETE /v1/organizations/external_storage/{external_storage_id}`) erases storage immediately only when two conditions hold together. First, the storage is pending configuration, available, or active but never attached. Second, no Enterprise Frontier Safeguards workspace policy lists it. Storage that misses either condition is not deleted at once: the call returns HTTP 400, and the error message says what to do next.